Anthropic's Marketing Material Self-Review Tool, a Claude-based check that the company's marketers run on their own drafts, flags issues such as publicity rights concerns, overstated claims, and statistical accuracy problems. It labels each flagged issue as low, medium, or high risk. The tool also suggests fixes, and it does so before the marketer submits a formal review ticket to the legal team.